**Q: I thought usage credits meant I'd never get cut off, but Claude just stopped letting me send anything. What happened?**

You've probably reached a spend limit. On Team and seat-based Enterprise plans, usage credits let you work past your seat's included limit, but owners can cap how much you spend. When you hit your individual spend limit, your usage credits pause automatically until the end of the month, and you have to wait for your usage limits to reset before using Claude again.

Once you've exceeded a set spend limit, Claude, Claude Cowork and Claude Code are unavailable to you until the next billing period or until your limits are adjusted. An Owner or Primary Owner can make that adjustment.